Earlier thinking blocks, the blocks that hold Claude's reasoning from past turns, remain part of a Claude API conversation. Because they stay, they count as input and occupy context. Thinking block clearing is the feature that frees this space. It matters in long conversations and agent work, where blocks from many turns have been sent back in `messages`.